**Q: Rust MCP tutorial client. Ran `cargo run`, got a usage line, program quit. Broken?**

It's working as designed. The Rust client from the Model Context Protocol (MCP) "Build an MCP client" tutorial starts the server itself, so it needs to be told which command to run. Bare `cargo run` with no server command prints the usage message and exits.

Type `cargo run --` and follow it with whatever command you would normally use to start your MCP server:

```bash
# Python server
cargo run -- python path/to/server.py

# Node.js server
cargo run -- node path/to/build/index.js

# Executable server
cargo run -- path/to/server-binary
```

All the arguments after `--` are treated as the server command, so the server can be written in Python, in JavaScript for Node.js, or compiled to a binary.